**`issue_refund`: one input, one lookup**

`issue_refund` is a sample risky tool for applications that use async tools on the Claude Messages API, where Claude keeps working during slow calls. Its sole input is the refund's ID. The function behind it searches for that refund's approval, and when none exists it answers with a `tool_result` whose `status` is `"failed"`. In Python, with the application's own names:

```python
def is_approved(refund_id, approvals):
    return refund_id in approvals

if not is_approved(refund_id, approvals):
    status = "failed"  # set on the tool_result block
```

A block can't carry both `status` and `is_error`.